What `client.beta.files.download(f.id)` returns in the TypeScript SDK is a response object, and reading the file's bytes from it is a separate step. Await `resp.arrayBuffer()`, convert the result with `Buffer.from`, and save it using `fs.writeFileSync`. For Claude Managed Agents (beta) session files, `outPath` is built from the file ID because `f.filename` is untrusted. Here `f` is a downloadable entry from the session's file list and `outDir` is an existing directory.

```typescript
const resp = await client.beta.files.download(f.id);
const buffer = Buffer.from(await resp.arrayBuffer());
const outPath = `${outDir}/${f.id}`;
fs.writeFileSync(outPath, buffer);
```